**Q: A teammate's Messages API request has `"transformations": {}` on every image block. Does that switch off server-side image processing?**

It doesn't. On an image content block in the Claude Messages API, an empty `transformations` object is equivalent to leaving the field out, so the default behavior still applies.

The optional `transformations` object configures what the server does to that image before the model observes it. Each key names a condition under which the server transforms images, and the key's value selects the transformation. Any key you omit keeps its default. To change something, set the key explicitly, as with `oversized_image`, which covers images beyond the model's maximum image size:

```json
{
  "type": "image",
  "source": {"type": "url", "url": "https://example.com/scan.png"},
  "transformations": {"oversized_image": "error"}
}
```